To learn when a Claude Developer API key will run out, you have three sources of warning. If you created the key and it lasts 3 days or longer, Anthropic emails you ahead of time; a 3-hour or 1-day key falls below that threshold. For a visual check, the Claude Console's API keys table displays every key's expiration. For a programmatic one, call List API Keys or Retrieve API Key in the Admin API and read the `expires_at` field.